**I'm in the middle of reworking a single flow in my shopping agent and the full suite feels like overkill on every iteration. What should I run while I'm still changing it, and how do I tell whether I'm getting anywhere?**

Run that flow's targeted set. The commerce-evals skill, from the commerce-builder Claude Code plugin in anthropics/commerce-agents, assigns exactly that to the period while one flow of a commerce agent is being changed. What decides is the failure set, meaning the cases that failed, read beside the previous run's failure set, which serves as the baseline. You look at which cases started failing and which stopped. The regression set still runs when the change is merged to the agent, a skill, a tool description, or a fixture.